The content-creation skill of Anthropic's marketing plugin recommends limiting each page or email to one primary call to action (CTA). Its wording is "One primary CTA per page or email — too many choices reduce conversions". The rule is the last of five CTA principles in the skill, following advice on action verbs, specificity, genuine urgency and reducing risk. The plugin belongs to the knowledge-work-plugins repository on GitHub.